A senior reviewer has seen too many valuations with a bare list of peers and a target price that rests on one set of assumptions. Task 3 of the initiating-coverage skill, in Anthropic's financial-services repository, rules out those shortcuts. It tells Claude that the comparable companies table must include a statistical summary showing the max, 75th percentile, median, 25th percentile and min, with all 5-10 peers analyzed on full data. The sensitivity analysis tab must cover multiple scenarios for WACC (weighted average cost of capital) and terminal growth. The price target must be researched and justified with a specific methodology. Skipping the comparable company analysis is not allowed, and neither is building a simplified discounted cash flow (DCF) analysis without sensitivity.